Reviewing hundreds of documents can be more than a single conversation holds. Claude Managed Agents addresses jobs of that size by having the session's agent write a program tailored to your description of the work. The program hands work to other agents, gathers each one's result, and merges those results. Such a program is a workflow, and the beta feature that lets the agent write it and start runs is dynamic workflows.